Kwame, a freelance developer, has taken over a client's recipe-sharing app. Today he wants a fast read on its security, and next week a deeper look, but he worries that a quick pass will hand him unverified claims.

The Claude Security plugin for Claude Code has a setting called scan effort, which controls how deep a scan goes:

* `low` is a quick first look. When scanning a codebase, it skips the architecture map.
* `medium` is the default.
* `high` does what `medium` does and adds more hunting for vulnerabilities in the same code.

His worry about verification doesn't apply, because findings go through the same independent verification at `low`, `medium`, and `high`. Kwame can choose `low` today and `high` next week by naming the level in his `/claude-security` request.